**To keep raw XML out of our UI, I plan to add "never reason, just answer" to the system prompt. We run Claude Opus 5 with thinking disabled. Good idea?**

That rule would backfire. When thinking is disabled, Claude Opus 5 can put `<thinking>` tags or other internal XML tags into the visible response, and system prompt rules that forbid thinking or reasoning make the leakage more frequent. Don't add it, and remove any similar rule you already have. The primary mitigation is keeping thinking enabled at a lower effort level. If thinking has to stay off, use a general instruction such as "Do not include internal or system XML tags in your response," which works better than naming the thinking tags.